A florist's ordering agent places courier bookings through the shop's own code. One morning a customer gets two deliveries: the client saw the same request listed again and booked it a second time. After a restart, its in-memory list of handled requests was empty too.

With async tools in Claude Managed Agents, a session setting that lets the agent work on while calls are open, repeats like this are expected. More than one idle event can list the same call, including a call the client has already started. Running each call once takes two writes. Before starting a call, the client saves its event ID. Before sending the result, it saves the result. Both go into storage that outlives the client process. A listed call whose ID is already recorded is not started again, and a saved result remains available after a restart.